**Handling the end of a Claude stream with Java futures**

Developers who prefer futures can detect the end of an async Claude API stream without implementing an `AsyncStreamResponse.Handler`. With the Anthropic Java SDK, a plain lambda handles the chunks and a `whenComplete` callback handles the outcome: `error` is null when the chunks are exhausted and non-null on failure. The link between the two is `onCompleteFuture()`, called on the result of `subscribe()`. The request below is a `MessageCreateParams` named `params`.

```java
AnthropicClient client = AnthropicOkHttpClient.fromEnv();

client.async().messages().createStreaming(params)
    .subscribe(chunk -> System.out.println(chunk))
    .onCompleteFuture()
    .whenComplete((unused, error) -> {
        if (error != null) {
            throw new RuntimeException(error);
        }
        System.out.println("No more chunks!");
    });
```